# Comparison: finishing setup for the data retention exemption and for EFS

Seeing **Approved** and a **Finish setup** button on an application in Anthropic's Verification Portal means that a company using Claude through a vendor's product can move to the last stage. That stage has two tracks with very different amounts of work.

| | Data retention exemption | Enterprise Frontier Safeguards (EFS, beta) |
| --- | --- | --- |
| Vendor condition | Has Legacy zero data retention (Legacy ZDR) and completed its steps with Anthropic | Supports EFS |
| Terms to accept | None | Yes, in the portal |
| Takes effect when | The vendor moves your requests | The vendor turns it on in its product |

**Exemption track.** The exemption lets Covered Models, the models that require data retention, run under the vendor's Legacy ZDR; it excludes Cyber Verification Program requests. Let the vendor know that you're approved. Approval alone doesn't activate the exemption, so ask the vendor to confirm when your requests have been moved.

**EFS track.** Start by reading what getting access changes. At portal.anthropic.com, find **Enterprise Frontier Safeguards** under **Programs** and click whichever setup button appears, such as **Finish setup**. The portal asks how each organization is used, which you answer with the setup guide's definitions of internal use and customer use. You then confirm the program requirements and accept the terms. Take care here: accepting the terms, choosing **Customer use** and linking another of your organizations are examples of choices that you cannot undo yourself.

The final EFS step goes through the vendor, which explains how to set up your bucket and key and then connects them. Don't add cloud resources in the Claude Console for requests sent through the vendor.